# Advice column: a gateway founder asks about Claude API user profiles

**The letter.** "I run a small gateway that resells Claude API access to developers. A colleague told me to set up user profiles. Do I have to hand Anthropic my customer list? And how does this relate to the ZDR and EFS options I'd like to offer later?"

**The reply.** Your colleague is right to raise it. Each developer on your gateway is an end customer, someone using Claude through your platform, and their calls arrive at Anthropic under your organization. As things stand, a single developer's usage can bring a restriction or ban on your whole business.

A user profile for each developer changes what enforcement can target. Once Anthropic can tell one developer's traffic from the rest, and from your own calls, it can restrict or ban that one profile instead of your organization.

You can keep the customer list. Neither creating profiles nor using them requires identifying information about your developers.

The two options you mention both involve accepting terms:

- **Zero data retention (ZDR).** If you offer it to end customers in promptable offerings on certain models, start by accepting terms that cover their traffic. Checking which developers are eligible and splitting your traffic into workspaces come after that.
- **Enterprise Frontier Safeguards (EFS).** Your organization can offer EFS to its end customers, and you accept the EFS terms in order to do so.

Begin by creating a profile for each developer and sending its ID with every request you make for them.